To learn from a script how many bugs Claude wants fixed before a GitHub pull request merges, look at the JSON counts that Code Review, Claude's managed review service, writes on the first line of the `Claude Code Review` check run's Details text. Minor issues are counted under `nit`, and bugs that were in the codebase before the pull request are counted under `pre_existing`. Important findings are counted under the key `normal`. In `{"nit":1,"normal":2,"pre_existing":0}`, two findings are Important, so a job that gates the merge fails because `normal` is above zero.